**Aren't localhost and 127.0.0.1 interchangeable? I was going to switch Claude Desktop's Vertex sign-in redirect to localhost because it reads nicer.**

Choose by what your identity provider (IdP) has registered. In Claude Desktop on 3P, `inferenceVertexWorkforceOidc` (since 1.10628.0) is the object describing the OpenID Connect provider for Workforce Identity sign-in to Vertex. Its `redirectHost` attribute is an enum with two values, `127.0.0.1` and `localhost`. Use `localhost` only if the redirect URI registered at your IdP specifies it, as in `http://localhost:<port>/callback`. If the registered URI has the form `http://127.0.0.1:<port>/callback`, don't switch to `localhost`.